With Claude Platform on AWS, the Messages API supports Enterprise Frontier Safeguards (EFS) for customer traffic at Beta status. Rather than naming individual versions, the platform's model entry reads "All models". EFS is the offering through which an approved company serves Claude to its eligible customers while the safety data stays in a bucket that the company or the customer holds.